`🏁 [Investigation complete]` is the closing post of an investigation in the claude-tag-oncall plugin for @Claude Tag in Slack. Its placement depends on the channel. In a dedicated incident channel, which is short-lived and opened per incident, it is also sent to the channel's top level. In a monitoring channel, a team's standing channel where alerts land, it stays in the alert's thread. Escalations and decisions in a monitoring channel stay in that thread too, with the current oncall @-mentioned there, never top-level and never broadcast.